Because run records contain the text of the documents being read, Anthropic's knowledge-wiki quickstart keeps them out of the repository entirely. This Claude Managed Agents example, in `managed-agents/knowledge-wiki` of anthropics/claude-quickstarts, stores them in the system's temporary directory, in a folder readable by the user alone: `/tmp/knowledge_wiki-<uid>/runs/`. A user who wants the records in a different location names it in the environment variable `COOKBOOK_RECORDS_DIR`.